The `"fresh"` worktree base in Claude Code, the default value of `worktree.baseRef`, normally branches a new git worktree from the repository's default branch on the remote. It has a fallback for cases where that starting point is unavailable. When the repository has no remote configured, or when `origin/HEAD` isn't cached locally and can't be fetched, Claude Code branches the worktree from your current local `HEAD` instead.